Bytes verified once may change afterwards, so a disk copy of a skill from a Model Context Protocol (MCP) server does not inherit the original check. A host can rehash the cached file with SHA-256 at every access, compare it to the entry's digest, and handle a mismatch exactly as on a fresh read. Alternatively, it can store files where the model, the model's scripts and tools, and other users cannot write, never editing them in place. Saved digest labels and timestamps do not qualify. SEP-2640, the MCP Skills Extension (Final, created 2026-04-23), requires one option per file and recommends filling the cache on demand.